Self-hosted Managed Agents under Legacy ZDR form the only exception to a data handling rule for memory curation in Claude Managed Agents. In every other case the feature is not eligible for zero data retention (ZDR). Transcripts last until you delete them, because a session is a stateful resource. The feature this rule describes is dreams, a research preview in which Claude reviews past sessions and an existing memory store and writes a reorganized one.